Hundreds of independent bakeries use one menu-writing app, and the app calls Claude on their behalf. Its developer tracks who sent what in a home-made log table, and she would like the requests themselves to be tied to the bakery that made them.

On Claude Platform, this is done by creating user profiles and attributing requests for the end customers who use Claude through a product. Here each bakery is such an end customer. The `claude-api` skill, an Agent Skill that gives Claude reference material for the Messages API, has a subcommand that helps change existing code to do both steps:

```text
/claude-api user-profiles
```

One condition applies. The `user-profiles` subcommand is part of the skill bundled with the latest version of Claude Code, so she updates Claude Code first and runs the command there, in the app's project.